Claude Fable 5.1, Anthropic's successor to Claude Fable 5 for long-running agentic coding, knowledge work, and research, is available on four platforms. Anthropic's changelog lists them as the Claude API, Amazon Bedrock, Google Cloud, and Microsoft Foundry. That list names Fable 5.1 only; Claude Mythos 5.1, which shipped alongside it, is for Project Glasswing participants.